**Does Cowork's monitoring export show individual model calls, or only the prompts people type?**

It shows individual calls. On Team and Enterprise plans, Cowork's OpenTelemetry (OTel) export logs an event named `api_request` for every API request it makes to Claude. Each one has the standard attributes, such as `session.id`, plus these:

- `event.timestamp`, in ISO 8601 format
- `event.sequence`, a counter for ordering events that share a timestamp
- `model`, for example `claude-sonnet-5`
- `cost_usd`, the estimated cost in US dollars
- `duration_ms`, the request duration in milliseconds
- token counts such as `input_tokens` and `output_tokens`
- `speed`, either `"fast"` or `"normal"`

Treat `cost_usd` as an approximation, and use your billing dashboard for official figures.